**How to record account-level activities for another email domain in the Compliance API Activity Feed**

Account-level activities, such as `account_deleted` or `trusted_device_enrolled`, belong to a member's account, so their `organization_id` is `null`. The Compliance API Activity Feed records them only when the member's email address is on a domain verified by the parent organization. Extending coverage to more members means verifying more domains.

1. **List the domains, subdomains included.** Each subdomain needs its own verification. A verified `example.com` leaves `eu.example.com` uncovered. Drop domains that you cannot verify, such as `gmail.com`, because the feed does not record these activities for members there.

2. **Check whether the parent organization requires SSO.** If it does, the requirement extends to a newly verified domain for the same products. Every person with an address on that domain must then sign in with SSO, whether or not they are a member. A person who is missing from your identity provider cannot sign in at all, so confirm who is set up there first.

3. **Verify the domain.** Follow the **Verify your domain(s)** step in the support article "Set up single sign-on (SSO)". Recording begins at that moment, and nothing earlier is backfilled.

4. **Read the feed with the parent organization's key.**

```bash
curl --fail-with-body -sS \
  "https://api.anthropic.com/v1/compliance/activities?limit=100" \
  -H "x-api-key: $ANTHROPIC_COMPLIANCE_ACCESS_KEY" \
  -H "anthropic-version: 2026-10-21"
```

Verification can also improve entries already in the feed. Activities recorded for a member on a domain you have not verified come back with placeholders: `0.0.0.0` for `ip_address`, `UNKNOWN` for `user_agent`, and `null` for each `previous_value` and `current_value` in `claude_user_settings_updated`. Most of these details are restored once the domain is verified.